**Annotated terminal session: a Python environment for Claude Models on Google Cloud (Anthropic managed)**

The commands below prepare a development machine to reach Anthropic's Claude API through a Google Cloud project. They assume that the gcloud CLI, which local development requires, is already installed.

```bash
gcloud config get-value project
```

The output is the project that gcloud currently uses. Use your own project ID wherever `my-project-id` appears next.

```bash
gcloud projects add-iam-policy-binding my-project-id \
  --member="user:you@example.com" \
  --role="roles/claude.user"
```

This binding gives your Google account the IAM role for making calls. Replace the email address with yours. Running it takes permission to change the project's IAM policy. The same account must have Application Default Credentials as well.

```bash
pip install -U "anthropic[google_cloud]"
```

The bracketed `google_cloud` is an extra of the `anthropic` package, and it supplies `AnthropicGoogleCloud`, the beta client for this offering. That client resolves Google credentials for you and constructs the base URL out of the project, the location and the workspace ID.

```bash
export ANTHROPIC_GOOGLE_CLOUD_PROJECT="my-project-id"
export ANTHROPIC_GOOGLE_CLOUD_WORKSPACE_ID="wrkspc_01AbCdEf23GhIj"
```

Two of those three values come from these variables. The first names the project, and the second names the workspace, the container that will own resources such as files and batches. The `ant` CLI picks up the same pair, although a version without support for the offering pays no attention to them.

A Rust developer would swap only the install step. The beta `google_cloud::Client` is switched on by a crate feature, and `tokio` is added alongside it:

```bash
cargo add anthropic --features google-cloud
cargo add tokio --features macros,rt-multi-thread
```